**Q: No count parameter on `create_subagents`. What decides how many helpers start?**

The length of the `per_subagent_instructions` list decides it. `create_subagents` is a custom tool in the Claude Cookbook's async multi-agent orchestration recipe (Anthropic Python SDK) that lets a lead agent spawn helpers at run time. Its handler creates one helper per list entry. If the lead omits the list or sends it empty, the handler falls back to `[""]`, which yields a single helper:

```python
base = block.input["base_instruction"]
per = block.input.get("per_subagent_instructions") or [""]
first_turns = [f"{base}\n\n{suffix}".strip() for suffix in per]
```

Here `block` is the lead's tool-use block. Each helper's first user turn is the shared base instruction, a blank line, and then its own suffix. With the empty fallback suffix, `.strip()` removes the trailing newlines.